**`upstream.tls` for HTTPS routes in an MCP tunnel**

The `upstream.tls` settings of a Claude Enterprise MCP tunnel's proxy cover routes that use `https://`. Set `include_system_cas` to `true` for a certificate from a public certificate authority (CA) or from one you added to the proxy's image:

```yaml
upstream:
  tls:
    include_system_cas: true
```

For any other private CA, set `ca_file` to a bundle holding that CA, mounted in the proxy's container, and keep the CAs already in it. The keys go under `gateway.config` in chart values, or in `config/mcp-proxy.yaml` on Docker Compose. All routes share them, so reuse an existing `upstream` key and preserve what other servers need.